The Post-hoc Analyzer in the skill-creator plugin suggests improvements for the skill that lost a blind comparison and files each one under one of six categories:

- `instructions`: changes to the skill's prose instructions
- `tools`: scripts, templates or utilities to add or modify
- `examples`: example inputs/outputs to include
- `error_handling`: guidance for handling failures
- `structure`: reorganization of skill content
- `references`: external docs or resources to add

The chosen value goes in the `category` field of each suggestion in the JSON output:

```json
"category": "tools"
```